**Which `anthropic-beta` value does the preserved-thinking probe put on the wire, and can I stack another one on top?**

Every request from `drop_block_probe.py` carries `thinking-binding-controls-2026-08-01`, the beta value for the thinking-binding controls. You don't supply it yourself, and on the Claude API the bare self-test command is enough.

When your production requests send some other beta, add it with `--beta`:

```text
python3 shared/preserved-thinking-migration/drop_block_probe.py --self-test --model <the target model id> --yes --beta <value>
```

The model id must be one with preserved thinking, such as Claude Fable 5.2 or Claude Haiku 5.5. A gateway that drops the `anthropic-beta` header defeats the probe regardless, so run it through production's path.